**Q: I came across something called `meeting-sdk/linux` in a Claude plugin repo. What is it, and what does it help with?**

It is a skill inside the partner-built Zoom plugin, a Claude plugin for planning, building and debugging Zoom integrations, kept in the anthropics/knowledge-work-plugins repository on GitHub. The file lives at `partner-built/zoom-plugin/skills/meeting-sdk/linux/SKILL.md`. Its subject is headless meeting bots, meaning programs that join Zoom meetings with no graphical interface, built on the Zoom Meeting SDK for Linux. The skill describes that SDK as enabling four things: server-side meeting participation, raw media capture, transcription and AI-powered meeting automation. Its description line summarizes the scope as C++ headless bots with raw audio and video access, transcription, recording and AI integration for server-side automation.